**Rates for each `usage` field**

The `usage` data recorded for Claude calls in an eval covers more than plain input and output, and every field gets a price in the cost estimate. Base input and output tokens are charged at the model's listed rate. Cache writes are charged at 1.25× the input rate. Cache reads have a rate that differs by model, so the figure for the specific model under test has to be used.